**I've used Claude Code in my terminal for months. When is a cloud session worth reaching for instead?**

Cloud sessions, where Claude Code works on a cloud VM against a clone of your GitHub repository, fit four situations well:

- **Several independent tasks at once.** Each gets its own session and its own branch, so you don't juggle multiple worktrees.
- **Repositories you haven't checked out.** Claude makes a fresh clone for every session.
- **Well-defined jobs that need little steering.** Submit the task, go do something else, and review the outcome when Claude finishes.
- **Questions about code.** You can explore a codebase or trace how a feature is implemented with no local checkout.

Stay local, or use Remote Control, when the work depends on your own config, tools, or environment.